**Choosing where a forked Slack thread lands**

Whether a continued conversation stays in the current Slack channel or moves to a different one depends on a single optional argument. With no channel given, Claude opens the new thread alongside the old one. With a channel mention placed before the prompt, Claude opens it in that channel, provided it is public and counts both the requester and Claude among its members. This argument belongs to `!fork`, the Claude Tag command that works from public-channel threads Claude has joined.

```text
@Claude !fork <prompt>
@Claude !fork #channel <prompt>
```